An effort sweep, meaning a test of the different effort levels on your own evals, is the recommended way to choose a setting for Claude Fable 5.2 and Claude Mythos 5.2. Settings from Claude Fable 5.1 should not simply be carried over. At `high` effort and above, give `max_tokens` a large value, because it is a hard limit on total output, counting thinking plus response text. Effort barely changes how long these two models' replies are, so adjust reply length and tone through the prompt.